An exchange's back-office lead wants consolidation proposals tied to the precise wallet and token, not to a ticker that might mean several things. The main discovery query of the tres-rollup-rules skill, in the TRES Finance plugin for Claude Code, groups sub-transactions by the four fields that define a rollup rule:

```graphql
query GroupByKey($ts_Gte: DateTime, $ts_Lte: DateTime) {
  subTransaction(
    timestamp_Gte: $ts_Gte, timestamp_Lte: $ts_Lte,
    excludeRollups: true,
    groupBy: ["belongs_to", "asset", "platform", "balance_factor"],
    aggregations: [
      { field: id, function: COUNT, alias: "count" },
      { field: fiatValue, function: AVG, alias: "avgFiat" }
    ]
  ) {
    groupedAggregations { groupKey results { alias value } }
  }
}
```

Each `groupKey` gives the wallet id (used as `internalAccountId`), the asset key (used as `assetId`), the platform and the balanceFactor, which is the direction. Claude therefore needs no name or symbol guessing. Each group also comes with its count and average fiat value.